**When an MCP tunnel's server certificate renews automatically**

Once the server certificate is within 30 days of expiring, a Helm-deployed Claude Platform MCP tunnel (research preview) with programmatic access renews it automatically. That default window is set by `serverCert.renewBefore`. The check happens every day, by default on the schedule `0 0 * * *` UTC, configurable through `serverCert.cronSchedule`; outside the window the run is a no-op. Operators still have to watch the expiry date and verify that each renewal finishes. The work is done by `setup renew-cert`, run from a CronJob whose name is the Helm `fullname` followed by `-cert-renew`.